**I'm pretty new to all this voice AI stuff. Does the Anthropic and Vapi session explain how the phone side and the language model side fit together, or is it only about what's already out there?**

It covers both how the pieces fit and what comes later. The on-demand webinar "Voice and Intelligence: Building the Human Interface for Customer Experience" takes up how real-time voice infrastructure and frontier LLMs (large language models) like Claude combine into what its page calls a "genuinely human interface." A separate topic looks ahead: where voice AI goes next, and how to position your team for it. Nikhil Gupta of Vapi and Marius Buleandra of Anthropic are the speakers.